An aquarium's water-quality agent reads one tank sensor, considers the value and chooses which tank to check next. Its developer works on Amazon Bedrock (bedrock-runtime) and wonders whether Claude Mythos 5 would suit that pattern.

The feature is interleaved thinking: thinking between tool calls, included in adaptive thinking. Through the Messages API on Amazon Bedrock (bedrock-runtime), the Mythos models that have it are Claude Mythos 5.2 and 5.1. Claude Mythos 5 is not listed. The other models with it available are:

- Claude Fable 5.2, 5.1 and 5
- Claude Opus 5.6, 5.5, 5, 4.8, 4.7 and 4.6
- Claude Sonnet 5.6, 5.5, 5 and 4.6
- Claude Haiku 5.5

Two older models, Claude Opus 4.5 and Claude Haiku 4.5, have it in beta and interleave only with extended thinking, which is deprecated.